**Q: What does the JSON look like when the Claude API returns a vault credential? I'm sketching out a parser.**

Here is a sample 200 response from the beta Retrieve a Credential endpoint, `GET /v1/vaults/{vault_id}/credentials/{credential_id}`:

```json
{
  "id": "vcrd_011CZkZEMt8gZan2iYPQfSkw",
  "archived_at": null,
  "auth": {
    "mcp_server_url": "https://example-server.modelcontextprotocol.io/sse",
    "type": "static_bearer"
  },
  "created_at": "2026-03-15T10:00:00Z",
  "metadata": {
    "environment": "production"
  },
  "type": "vault_credential",
  "updated_at": "2026-03-15T10:00:00Z",
  "vault_id": "vlt_011CZkZDLs7fYzm1hXNPeRjv",
  "display_name": "Example credential"
}
```

It has nine top-level fields: `id`, `archived_at`, `auth`, `created_at`, `metadata`, `type`, `updated_at`, `vault_id` and `display_name`. Your parser should accept null for `archived_at`, as in this sample. Both `auth` and `metadata` are nested objects here. The whole thing is a `BetaManagedAgentsCredential` object, and sensitive fields never appear in it.